A detour through another model doesn't destroy earlier reasoning as long as your code keeps the thinking blocks in the history. Claude Opus 5.5 skips blocks from Claude Fable 5.1, yet when the conversation returns to Fable 5.1, that model reads them again and also reads the block from Opus 5.5's turn. Nothing was invalidated: your messages were left as sent, and a drop is not an edit. Removing blocks yourself is the one thing that makes the loss final under preserved thinking on the Claude API.